**Checking a dependency before upgrading the TypeScript AWS package**

A TypeScript project moving from version 0.8.0 to 0.9.0 of Anthropic's AWS SDK package has a dependency to check, because 0.9.0 set a minimum version for another package on 2026-10-20. That minimum was 0.136.0, with later versions also accepted. The package that the AWS package in the `anthropic-sdk-typescript` repository began requiring at that level is `@anthropic-ai/sdk`.